Sofia, a data analyst, wrote a skill for Claude Code that checks spreadsheets with a small script stored next to the skill's SKILL.md file. She typed the full path from her own laptop into the instructions, and the path was wrong as soon as a coworker put the skill in a different folder.

The `${CLAUDE_SKILL_DIR}` variable fits this problem. Added in Claude Code 2.1.69 (March 5, 2026), it lets a skill reference its own directory in its SKILL.md content. Sofia replaces the hard-coded path with the variable:

```markdown
To validate a spreadsheet, run ${CLAUDE_SKILL_DIR}/check_sheet.py
```

Here `check_sheet.py` is her own script. The variable stands for the skill's directory, so the line no longer names a location on her machine. Her coworker needs Claude Code 2.1.69 or later for the variable to be available.